**What corner-radius and shadow values does Claude hand to my MCP App, or do I have to define all that myself?**

You don't have to define them. An MCP App, the interactive interface that appears inside a Claude conversation, automatically receives style variables from the host client as CSS custom properties. Besides color and typography tokens, the set includes radius tokens, a border width token, and shadow tokens. Your stylesheet can reference them for rounded corners, outlines, and drop shadows:

```css
.card {
  border-width: var(--border-width-regular);
  border-radius: var(--border-radius-md);
}
```

The reason to use them is consistency: when your CSS draws on the host's tokens, the app's interface feels native to Claude.